"We have a score. What do we do with it?" The question comes from the lead of a bike-share company whose Claude-powered assistant answers riders' text messages about docking problems. Four people on the team want four different things next.

Once `/claude-api build-eval` in the claude-api skill has produced an eval (reviewed inputs, a runner, a validated grader and a baseline number), the follow-on workflow depends on why the eval was wanted:

- The engineer who wants to push the score upward goes to `/claude-api hillclimb`, which hill-climbs on the eval.
- The finance-minded colleague who wants lower spend while quality holds goes to `/claude-api cost-optimize`.
- The one fielding complaints about slow replies goes to `/claude-api latency-optimize`, to cut response time while quality holds.
- The developer planning a switch to a newer model, one not yet made, goes to `/claude-api migrate`.